**Q: I want a clean slate. Can I disconnect our Slack workspace from Claude Tag and pair it again immediately? Do I reinstall the app?**

No reinstall is needed, because the Claude app remains installed in Slack after a disconnect. A workspace admin sends `@Claude connect` in the workspace to pair it again, either with the same Claude organization or with another one.

Hold off on the "immediately" part, though. If you want the data deleted and you're pairing back to the same organization, wait a few minutes. A new pairing that lands while the deletion is just starting can cancel it. After the deletion has run, the new pairing begins without the deleted data.